Reviewing eval transcripts for a warehouse inventory agent has become slow. The developer has been gluing the agent's reasoning onto the front of each reply and typing tool labels into the message text, so every entry is a wall of words.

The hillclimb state schema (v2), the JSON format rendered into the hillclimb eval report, has separate places for this material. A `Turn`, meaning one entry in a transcript, takes three optional fields beside its required `role` and `content`. `name` holds the tool name on `tool_call` and `tool_result` turns. `thinking` holds the assistant's extended thinking, which the report shows as collapsible. `attachments` is an `Attachment[]` list of artifacts. Moving the reasoning and labels into these fields leaves `content` clean:

```json
[
  {"role": "tool_call", "name": "check_stock", "content": "{\"sku\": \"A12\"}"},
  {"role": "assistant", "content": "40 units remain.",
   "thinking": "The stock check returned 40."}
]
```